Elena, a freelance translator, is finishing a contract and will return the agency's laptop on Friday. She signed in to Claude with her Google account on the first day and wants to cut that link before she leaves. The agency runs Claude Desktop on 3P with Google Cloud's Agent Platform and uses in-app Google sign-in, where users sign in with their Google account inside the app.

With that sign-in method, Elena can sign out by revoking the app from her Google Account's third-party connections page at https://myaccount.google.com/connections. Claude Desktop detects the revoked token and shows a **Sign in again** prompt. Clicking that prompt reopens the Google consent flow in the browser, which is also how she would get back in if the agency extended her contract.